**How to produce and post an incident chart under claude-tag-oncall's rules**

The charts reference (`references/charts.md`) in Anthropic's claude-tag-oncall plugin gives Claude these instructions for getting a figure into a Slack incident thread.

1. **Fetch and draw it yourself.** Pull the data with whatever tools the current session holds, and plot it with a library such as matplotlib.
2. **Write the title as a finding.** Use plain words that say what was found, never the metric id, and include the date. Put absolute times on the axis. Keep to one timezone throughout and name it.
3. **Save a sharp PNG.** Use 200 dpi or more. The common default of 100 dpi is blurry in Slack.
4. **Keep the working files.** Store the data tables and the render script next to the PNG; a scratch directory is acceptable. A later "re-render to now" during the same incident is then cheap.
5. **Look at the result.** Open the saved PNG before posting. Confirm that nothing is clipped, that no labels overlap, and that the takeaway can be seen at Slack preview size.
6. **Write a one-line caption.** The takeaway comes first, and the time window and data source follow it.
7. **Match the caption to the message.** Each number in a caption must also appear in the message text, so that text and charts never disagree.
8. **Upload the files.** When there are several images, send them together in one file-upload call rather than making a call per image. Do not paste chart source as a substitute, because Slack renders none of it.